"One page, one deliverable" is a rule in the artifact style guide of Anthropic's small-business plugin. An HTML file written while building an artifact (the page a skill publishes) is scaffolding, so the skill does not attach it, offer it for download or present it beside the page. An owner handed both would have to work out which one is real. The only file shipped next to an artifact is a genuinely different format the skill already promises, such as an XLSX workbook, DOCX redline or PDF packet.